**Q: I assumed skill sharing in Claude starts switched on for every organization, so plugin sharing with colleagues would work everywhere right away. True?**

That isn't true for every organization. Anthropic's changelog entry "You can now share plugins" states that skill sharing is off by default for organizations with HIPAA readiness or other regulated configurations. This affects plugins because, on Claude Team and Enterprise plans, sharing a plugin with specific people follows the skill sharing setting. In an organization with one of those configurations, plugin sharing with people therefore starts off too. Turning skill sharing on also turns on plugin sharing with people.